At which points does streaming code wait on the Claude API Rust SDK, and where can an SDK call fail? The answer to both questions is the same three steps: opening the stream, fetching an event, and retrieving the complete message. The calls are `create_stream(params).accumulate()`, `try_next()` and `final_message()` respectively, and every one of them is written with `.await?`.

```rust
// Open
let mut stream = client.messages().create_stream(params).accumulate().await?;
// Fetch events
while let Some(event) = stream.try_next().await? {
    // use event
}
// Complete message
let message = stream.final_message().await?;
```